**`jobs.query` and `jobs.getQueryResults` in BigQuery**

`jobs.query` is the BigQuery REST API method that runs a synchronous query. Its body fields, as listed in the bigquery-api skill of claude-tag-plugins, are `query`, `useLegacySql` (set to false), `timeoutMs`, `maxResults`, `dryRun`, `parameterMode`, `queryParameters`, `defaultDataset` and `labels`. Its companion, `jobs.getQueryResults`, fetches or pages the results and accepts `location`, `maxResults`, `pageToken`, `startIndex` and `timeoutMs`. In the paths, `{p}` is the project.

```
POST /projects/{p}/queries            # jobs.query
GET  /projects/{p}/queries/{jobId}    # jobs.getQueryResults
```